**An admin's questions about a Claude Enterprise adoption dashboard**

*Can the dashboard show who finished training?*
Yes. On December 21, 2026, the Admin API added an endpoint that reads Claude Academy enrollments: which members took which courses, and who completed them. It is for Claude Enterprise organizations, and it takes an Enterprise Admin API key with the `read:academy` scope. Organizations with HIPAA readiness enabled can't use it.

*Why did the `cowork` line dip in late December 2026?*
One possible cause is a reporting change of December 18, 2026. Some Claude Science plugin use began counting under the `science` product instead of `chat`, `cowork`, or `chat_cowork_unified`. The change applies to the Usage and Cost Analytics API and to the usage and cost reports of the Claude Enterprise Analytics API.

*Were older numbers reclassified?*
No. Earlier usage stayed under its original product.

*What should the product filter list?*
A filter that names any of those three values should add `science`. That value also covers the Claude Science app, so the new total can include app usage as well as plugin usage.

*The plugin tile shows a version that members say they don't have. Which is right?*
The members may be. Under a gradual rollout announced on December 18, 2026, a Git-synced update to an organization-owned plugin can wait for its content scan while members keep their current version. A tile built on Plugins API code that treats the newest version as the served one needs updating.